**Q: As an admin, I worry about failure modes. If Claude can't fetch a member's role permissions for a moment, could a blocked connector tool slip through?**

No. On Claude Enterprise plans, when custom-role connector permissions briefly can't load, access fails toward denying and never toward granting. No blocked tool ever reaches the connected service, whether that's Slack, Google Drive, Jira, or another connector your organization has added. What the member sees is a banner reporting that connectors couldn't load, along with a retry. A member who reports that banner should use the retry it offers.